No SDK is required to try a Claude model on Azure-native endpoints with Azure-native authentication. A plain HTTP request sent with cURL is enough, and the `ant` CLI can make requests too. For application code, Anthropic's client SDKs add support by means of a package or client class specific to the platform. The offering that all of these routes reach, with features that include the 1M-token context window, is Claude in Microsoft Foundry.